The Zoom SCIM2 API, Zoom's set of group and user endpoints under `/scim2`, uses the base URL `https://api.zoom.us`, according to the SCIM2 reference in the Zoom Plugin for Claude (part of Anthropic's knowledge-work-plugins repository). The same reference names the canonical OpenAPI JSON for this product area, which is published on the Zoom API Hub:

```
Base URL:     https://api.zoom.us
OpenAPI JSON: https://developers.zoom.us/api-hub/scim2/methods/endpoints.json
```